A parallelization workflow splits a complex task for Claude into sub-tasks that run simultaneously and are then aggregated, and those sub-tasks do not need to be identical. Each one can have a specialized prompt, different tools, or a unique approach tailored to its specific purpose. In a material recommendation app, for instance, the request that evaluates metal can carry different criteria from the request that evaluates ceramic.